**The trend line rises, but has anything moved?**

A status table can show each variant of a Claude-powered app slightly ahead of the last while every interval still overlaps its neighbors. Those rounds have not shifted the eval score beyond noise, whatever the point estimates suggest. More content edits are the wrong next move, and sorting the leftover failures by root cause comes first. When this persists over several rounds in a row, `/claude-api hillclimb` treats it as a likely plateau.